Fallback credit is a token-based billing feature of the Claude Messages API, in beta under `fallback-credit-2026-07-01`. It applies when a Claude model refuses a request and your code sends that request to a different model. The refusal hands back a token, and the retry returns it. Billing then treats the conversation as though the second model had been handling it from the beginning, so you don't pay to cache the same conversation twice. Send the beta on both requests, and expect that some refusals come with no token.